# Specification, Code and Timing in a Long-Running Coding Agent

Anthropic's Long-Horizon Coding Agent Demo, built for AWS re:Invent 2025 and now archived at `anthropics/riv2025-long-horizon-coding-agent-demo`, can be studied in three parts: a document that says what to build, code that runs the agent, and settings that govern time.

The document is `BUILD_PLAN.md`, which the README calls "the most important file" because "it tells the agent exactly what to build." A plan is expected to describe the project and its audience, the technology stack, the API with its endpoints and request/response schemas, the data models, the UI, and the test requirements. The default project, Canopy, supplies a complete example at `prompts/canopy/BUILD_PLAN.md`.

Responsibility in the code is split by function. The main orchestrator, `bedrock_entrypoint.py`, clones the repository and starts the agent. Session management falls to `claude_code.py`, a wrapper around the Claude SDK. Three modules in `src/` handle narrower jobs: Git commit and push logic is in `git_operations.py`, calls to the GitHub API are in `github_integration.py`, and the heartbeat and metrics are in `cloudwatch_metrics.py`.

Three variables control timing. An agent session may last up to `SESSION_DURATION_HOURS`, which is `7.0` by default. `PUSH_INTERVAL_SECONDS` sets how often commits are pushed and `SCREENSHOT_INTERVAL_SECONDS` sets how often screenshots are captured; each defaults to `300`, or five minutes.